Short-lived tokens are the recommended practice for Zoom Video SDK JWTs in the authorization reference of the partner-built Zoom plugin for Claude. It sets `iat`, the issued-at timestamp, 2 hours in the past and `exp`, the expiration timestamp, 10 seconds from now. A 10-second window is sufficient, the reference says, because the token is generated just before joining.

```javascript
const iat = Math.floor(Date.now() / 1000) - 7200; // 2 hours in the past
const exp = Math.floor(Date.now() / 1000) + 10;   // 10 seconds from now
```